The title block of a drawing or plan sheet is what Claude is told to read first under the proposal-builder skill in Anthropic's Small Business plugin. Four items there matter to the skill: the revision, the date, the scale, and whether the sheet is issued for construction or is preliminary. Its discovery extraction reference explains the ordering in one sentence: "A quote against a superseded revision is a quote against the wrong job."